The `/claude-api latency-optimize` workflow in the claude-api skill, which shortens waits in Claude API applications, can be used in several ways. It can answer one question, try one idea, list options, link to the right documentation page, or run an unattended search for speedups. The user chooses which changes to examine, how deep to go, how often to check in, what form the answer takes and when to stop. Six ground rules are fixed regardless of those choices, because they protect the result.